**Briefing: Anthropic's webinar on evaluating AI agents**

**What it is.** "Evals for AI Agents: How Product Builders Get the Most Out of Every New Model" is a webinar from Anthropic's Applied AI team, available on demand on claude.com. Its subject is evals, short for evaluations, as they apply to AI agents. The featured speakers are Preston Tuggle and Jimmy Chan, both of Applied AI at Anthropic.

**The problem it starts from.** Anthropic's description of the webinar opens with a claim about the state of practice: "Most teams shipping AI agents can't tell whether a new model actually improves their product."

**What it shows.** The session draws on the teams that Anthropic's Applied AI team works with and presents three things those teams do:

1. They evaluate their agents end to end.
2. They decide quickly whether a new model is worth switching to.
3. They stay confident that their product performs at the level customers expect.

The second item answers the opening claim most directly, since both concern what a team should conclude when a new model becomes available.

**Where the examples come from.** The webinar uses real examples from startups building on Claude. Anthropic says viewers will leave with something they can put into practice the same week.